**Prefix matching on the subject seems like the normal way to group identities in OIDC setups. Why would it be off limits for App Engine tokens going to the Claude API?**

Prefix matching needs a subject with a predictable beginning, and Google's has none. In a Google-signed identity token, `sub` is the service account's opaque numeric unique ID, such as `104892101234567890123`, with no stable prefix. So never use `subject_prefix` in an Anthropic federation rule (the Workload Identity Federation resource that says which tokens may be exchanged for Claude API access) for Google tokens, whether they come from App Engine, Cloud Run, Cloud Functions, Compute Engine, or GKE. Put the whole ID in `claims.sub`. You can look it up with:

```bash
gcloud iam service-accounts describe inference-worker@my-project.iam.gserviceaccount.com --format='value(uniqueId)'
```